A data analyst has a Python agent that fetches temperatures many times a day. She wants those lookups approved in advance. She also assumes that anything missing from her approval list disappears from Claude's view.

The allowed tools option of the Claude Agent SDK meets the first need, but her assumption is wrong. Tools listed in it (`allowedTools` in TypeScript, `allowed_tools` in Python) are pre-approved, apart from the calls that no allow rule approves. It is a permission setting, so calls to tools she leaves off the list go through the permission flow rather than vanishing.

```python
options = ClaudeAgentOptions(
    mcp_servers={"weather": weather_server},
    allowed_tools=["mcp__weather__get_temperature"],
)
```

The entry follows the pattern `mcp__{server_name}__{tool_name}`, and `weather_server` is her custom tool server. To take a built-in tool out of Claude's context, she would omit it from the `tools` option or put its bare name in `disallowed_tools`.